**When a coach or member asks Claude about a Fysigo training program**

A coach or member may ask Claude to build, change, assign, review or log a training program. If the Fysigo tools are connected, requests of this kind are what `fysigo-mcp` is meant for, according to its own description. That component belongs to the Fysigo plugin for Claude, carries an 18+ only restriction, and serves to run a Fysigo coaching practice by way of the Fysigo MCP server.